**Questions about the limits of the single-agent-loop-kit as-tool run**

On 2026-10-09 the support-desk example in anthropics/single-agent-loop-kit was run with its `diagnostics` subagent called as a tool (variant v1) and compared with a baseline. The run's README is explicit about what it leaves unshown.

*Were there enough repetitions to decide?*
Not at first. The README says two reps per task was too thin to decide on. Reaching a decision took 16 more conversations, which were four more reps of tasks t01 and t10 on both variants, and the README still calls six reps a small number.

*Did the eval cover every serial-number case?*
No. At the check-in after the baseline, the session found no task where the serial number arrives on a second turn and no task for a serial number that does not exist. The person proceeded with both gaps known and open. They have since become t18 and t19, which have not been run on a real model.

*Did the main agent verify what `diagnostics` concluded?*
It could not, although step 4 of the kit's runbook, calling a subagent as a tool, asks for a check against data. The main agent here is a router without data tools, and it had only the evidence list that came inside the result.

*Could the router still see the old `delegate` route while v1 was scored?*
No. `diagnostics` left the `delegate` list and the router's prompt in one change, so the route was already out of sight.

*Is the old route gone from the code?*
It is not. The branch still carries the dispatch code, which would run `diagnostics` if asked, and only the list the router is shown keeps it closed. The person left the branch exactly as scored.